A ticket lands on the board of a bike-share operator: "Move the rider-feedback classifier to the `2026-10-21` Claude API." The service is written in Ruby, and the developer who picks up the ticket needs to turn that date into a gem release number.

The answer is 2.0.0. The date `2026-10-21` names an API version of the Claude API, and version 2.0.0 of the Anthropic Ruby SDK (the `anthropic` gem) is the first release to use it. No earlier release of the gem uses that API version.

The link between the two numbers comes from how the SDK picks its API version: requests use the one that was current when the SDK's major version was released. The ticket is therefore completed by upgrading the gem to the 2.x major version, following the guide "Migrating to API version 2026-10-21."